Catering orders reach a food-truck cooperative by email. The Java developer needs three things from Claude's extraction: an explanation attached to one field, a real calendar date, and a dish list that is never empty. So far the prompt asks politely and code checks afterward.

Structured outputs bind Claude's JSON to a schema, and the Claude Java SDK reads two annotation families when deriving it from a class. Jackson Databind annotations add descriptions and include or exclude properties. Swagger Core (OpenAPI 3) `@Schema` and `@ArraySchema` add type-specific constraints.

```java
static class CateringOrder {
    @JsonPropertyDescription("The person who will meet the truck")
    public String contact;

    @Schema(format = "date")
    public String eventDate;

    @ArraySchema(minItems = 1)
    public List<String> dishes;
}
```

The families mix freely on one class. Should a Jackson annotation and a Swagger annotation set the same schema field, the Jackson one takes precedence.